A quality assurance officer is reviewing a draft protocol and asks what it says should happen if participant information ends up with someone who should not have it.

The clinical-trial-protocol skill in Anthropic's anthropics/life-sciences repository handles this as a confidentiality breach, in protocol Section 10.3, Confidentiality and Privacy. The breach is reported to the sponsor and to the IRB, the study's review board. Participants are told as well, if identifiable. Mitigation measures are implemented.

Reporting also extends to the relevant authorities, and which one depends on the law involved. For HIPAA, which the skill applies to US studies, the report goes to OCR. For GDPR, which it applies to studies with EU participants or sites, the report goes to the supervisory authority. He confirms that the draft names the authority that matches the trial's locations.